**The tool search tool and `defer_loading`**

The tool search tool on the Claude API lowers the token overhead of tool definitions. With it in the request, any tool marked `defer_loading: True` is left out of the prompt prefix, so the prefix contains only the tool search tool and the tools you did not defer. When Claude needs a deferred tool, it loads that tool by name, and the prompt cache is preserved. The feature suits tools that are not needed on every turn. In Python, an existing tool definition `t` is deferred like this:

```python
deferred = {**t, "defer_loading": True}
```